### Standard vs. fast, side by side per model?

*Need a weekly table: Claude model in rows, fast mode and standard in columns. Query?*

Group on `speed` and `model` together. The `speed` dimension of the legacy Usage and Cost API's usage endpoint separates fast mode usage from standard usage:

```bash
curl "https://api.anthropic.com/v1/organizations/usage_report/messages?\
starting_at=2026-02-01T00:00:00Z&\
ending_at=2026-02-08T00:00:00Z&\
group_by[]=speed&\
group_by[]=model&\
bucket_width=1d" \
  -H "anthropic-version: 2026-10-21" \
  -H "x-api-key: $ANTHROPIC_ADMIN_KEY"
```

If you only want the fast column, replace `group_by[]=speed` with the filter `speeds[]=fast` and keep `group_by[]=model`. The `speeds[]` filter accepts two values, `standard` and `fast`. This endpoint is supported for Claude Console organizations and takes Admin API credentials, such as the admin key shown in the `x-api-key` header.